Rashid maintains a backend service that schedules freight pickups through a Model Context Protocol (MCP) server. The service identifies itself with a web address pointing to its JSON description, and he wants it to authenticate as well when it exchanges an authorization code for an access token.

His setup uses Client ID Metadata Documents, in which an HTTPS URL serves as the `client_id`. In MCP authorization (version 2026-07-28), such clients MAY use `private_key_jwt` for client authentication, for example on requests to the token endpoint. This needs an appropriate JWKS (JSON Web Key Set) configuration, as described in Section 6.2 of the IETF draft draft-ietf-oauth-client-id-metadata-document-00.

The method is optional; the specification's own example document sets `"token_endpoint_auth_method": "none"`. Rashid chooses `private_key_jwt` and follows Section 6.2 to configure his JWKS.